`onAudioData`, `onTranscriptData`, `onChatData` and `onScreenShareData` are the methods through which a client of the `@zoom/rtms` SDK receives media from Zoom Realtime Media Streams (RTMS). Each takes a callback that is called with `(data, timestamp, metadata)`, and `metadata.userName` holds the participant's name. The RTMS quickstart in the Zoom plugin for Claude uses them like this:

```javascript
const client = new rtms.Client();

client.onAudioData((data, timestamp, metadata) => {
  console.log(`Audio from ${metadata.userName}`);
});

client.onTranscriptData((data, timestamp, metadata) => {
  console.log(`${metadata.userName}: ${data}`);
});
```